A platform engineer keeps a folder of shell scripts that add, inspect and remove her team's skills on Anthropic's API. The rest of her tooling is in Rust, and she wants typed calls in place of the scripts.

The Anthropic Rust SDK (`anthropic-sdk-rust`) exposes these operations on `client.skills()`. Two methods return a `Skill` when awaited: `create(SkillCreateParams)`, which calls `POST /v1/skills`, and `retrieve(SkillRetrieveParams)`, which calls `GET /v1/skills/{skill_id}`. For an inventory, `list(SkillListParams)` calls `GET /v1/skills` and returns `Page<Skill>`. For cleanup, `delete(SkillDeleteParams)` calls `DELETE /v1/skills/{skill_id}` and returns `DeletedSkill`.

```rust
// params is a SkillListParams
client.skills().list(params).await
```

Those four methods cover her scripts. Versions of a skill sit one level deeper, under `client.skills().versions()`.